An off-the-shelf logging proxy saves complete HTTP exchanges by default, and the developer of a warehouse-robot help desk switches it on to investigate dropped reasoning on Claude Fable 5.2. Every saved request now contains the team's API key.

For diagnosing preserved thinking, the Claude API check that ties each `thinking` block to the conversation before it, a capture needs two things only: the request body and the `anthropic-beta` header. The `x-api-key` and `Authorization` headers must never be written to it. Nothing is lost by leaving them out, because `drop_block_probe.py`, the probe that replays captures, reads no other part of a capture and prints a warning when one carries a credential. The probe authenticates on its own from `ANTHROPIC_API_KEY` or `ANTHROPIC_AUTH_TOKEN`, and it cannot replay captures taken on Amazon Bedrock or Google Cloud Vertex AI.